**The Admin API as seen from a Claude Enterprise organization**

Anthropic's Admin API is one collection of HTTP endpoints, all rooted at `https://api.anthropic.com/v1/organizations/`. Two kinds of organization call it. A Claude Console organization belongs to Claude Platform, and a Claude Enterprise organization belongs to claude.ai. They share the base URL but authenticate with different Admin API keys, and each kind can reach only its own subset of the endpoints.

For Claude Enterprise, the user management endpoints handle the people in the organization. A program can list members, find one by email address, change a member's role, remove a member, or sign a member out everywhere while leaving the membership in place (this last action is in beta). It can also send and withdraw invites, maintain the enterprise's groups and who belongs to them, and read the organization's custom roles.

Part of that surface is shared. Member and invite endpoints are the same endpoints for both organization types. Group and custom-role endpoints have no Claude Console counterpart and exist for Claude Enterprise alone. The exclusion also runs the other way: workspaces, API keys and rate limits are Admin API resources for Claude Console, and a Claude Enterprise organization cannot call them. The IP allowlist endpoints are open to both types, in beta.

Custom roles are a special case within the Enterprise subset, because access to them is read-only. The Admin API reports which custom roles exist and which groups they are attached to, but it cannot alter a role or an attachment. An administrator makes those changes in claude.ai organization settings at https://claude.ai/admin-settings.